**Project and scheduled task keys in Claude Desktop on 3P**

`projectsEnabled`, `managedProjects`, `projectCoordinatorEnabled` and `scheduledTasksEnabled` are Capabilities keys in the managed configuration of Claude Desktop on 3P (third-party). The app shows them as Allow projects, Managed projects, Project coordinator and Allow scheduled tasks, in the same order. All four carry the Admin Console badge, the mark for keys that also work with Admin Console deployments.